**Declaring the wait tool means handling it everywhere**

The wait tool (`wait_20261101`), once in `tools`, can be called by Claude in any response, even with no async call running. Your application has to be ready to answer each such call. The Claude API also counts it among the request's tools. Where forced tool use is allowed, a `tool_choice` of `any` can pick it and a `tool_choice` of `tool` can name it. All of this applies on models that support async tools.